A release manager who maintains an SDK repository governed by the `CLAUDE.md` of anthropics/anthropic-sdk-typescript wants the next release to carry a specific number. A teammate offers to change the number by hand.

The guide rules that out: release automation writes the version, so nobody edits it manually. Where PRs add changelog entries, which is the case when `.version-manifest.json` exists, a maintainer sets the next release's version by adding the file `.changelog/version`. It holds one line, a version higher than the current one, for example:

```
2.0.0
```

A PR that adds only that file needs no changelog entry.

Without `.version-manifest.json`, the process differs. Automation writes `CHANGELOG.md` and the version files from the commit subjects, and a manual edit is either overwritten or conflicts with the release PR.